A compaction summary is the text that the Claude Messages API writes to replace older context when threshold compaction (the beta `compact_20260112` edit) runs. It can still include confidential values, even where the summarization prompt tells Claude to leave them out, as the default prompt does on Claude Opus 5.6 and Claude Sonnet 5.6. For that reason, an application should not show the summary to end users.